**Calling List Service Account Workspace Members with curl**

List Service Account Workspace Members, a Claude API endpoint, can be called from a shell to list a workspace's service accounts:

```bash
curl https://api.anthropic.com/v1/organizations/workspaces/$WORKSPACE_ID/service_accounts \
    -H 'anthropic-version: 2026-10-21' \
    -H "Authorization: Bearer $ANTHROPIC_API_KEY"
```

`$WORKSPACE_ID` is the ID of the workspace. Despite the variable's name, the bearer value must be an OAuth access token with the `org:admin` scope, since Admin API keys are not accepted. The `anthropic-version` header is optional.